Filtering out restricted projects before a tagging run with the beta project tag endpoints isn't something an API can help with, because none reports which claude.ai projects carry the restriction. The restriction in question applies to projects in the new projects experience: a person can use the project only from a device that they registered as trusted. Projects in this state are described as protected with trusted devices.